Calls to `web_fetch` add to what an operator of a self-hosted Claude Managed Agents server pays. The tool, which lets agents read web pages through the server's inference provider, adds a model request each time it fetches. Billing for that request comes from the inference provider and goes to the operator, so ten fetches in a session mean ten additional billed model requests.